**I'm writing an integration test for interrupting and redirecting in Claude Managed Agents. What ordering can I assert?**

After you send `user.interrupt` followed by `user.message` to a Claude Managed Agents (beta) session, three things happen in order:

1. The agent applies the interrupt. A model response in progress stops immediately, but tool calls that are running can delay this step.
2. The `user.interrupt` event appears on the event stream, and a `session.status_idle` event closes the interrupted turn.
3. The `user.message` that you queued behind the interrupt begins the next turn.

Avoid asserting a fixed delay for step 1. The idle event in step 2 isn't guaranteed either when the session has workflow runs open: a run that's running can hold the session in `running`, so `session.status_idle` might not arrive.